# Worked example: checking one Streamable HTTP request under MCP 2026-07-28

A Model Context Protocol (MCP) client sends a POST over the Streamable HTTP transport to run a tool, and the server follows the 2026-07-28 revision of the specification. This example walks through what that revision expects of the exchange.

**Headers.** SEP-2243 made the standard request headers `Mcp-Method` and `Mcp-Name` required on Streamable HTTP POST requests, so the client sets them. The same proposal added `x-mcp-header`, which supports custom headers drawn from tool parameters.

**Metadata.** The request's `_meta` holds the protocol version and the client capabilities. This client also takes part in distributed tracing, so it follows the OpenTelemetry trace context conventions that SEP-414 documented. The keys present are:

```
io.modelcontextprotocol/protocolVersion
io.modelcontextprotocol/clientCapabilities
traceparent
tracestate
baggage
```

The last three keys propagate trace context.

**Failure cases.** SEP-2575 defined the HTTP status for each of these protocol errors:

- The client leaves out a required `_meta` field. The server MUST reply `400 Bad Request`.
- The request depends on a client capability that the client did not declare. The reply MUST again be `400 Bad Request`.
- The method is one that the server does not implement. The reply MUST be `404 Not Found`.

**JSON-RPC codes.** The client's error table uses the final numbers: `-32020` for `HeaderMismatch`, `-32021` for `MissingRequiredClientCapability` and `-32022` for `UnsupportedProtocolVersion`. Earlier drafts of the revision had numbered them `-32001`, `-32003` and `-32004` respectively. `HeaderMismatchError` entered the schema in this revision after existing only in the transport prose.